**Jumping into an editor on the Linux side**

While Claude refactors a parser, Sofia spots a function she would like to adjust herself. Her project is inside an Ubuntu distribution under WSL 2 on Windows, and her Claude Code Desktop session runs there too. Her routine so far has been to launch VS Code separately and connect it to Ubuntu by hand before hunting for the project.

Claude Code Desktop offers "Open in editor" for this. In a WSL session, meaning a Code tab session running inside a WSL 2 distribution, "Open in editor" opens VS Code connected to that distribution through Remote - WSL, the VS Code feature for working in WSL. Sofia selects it and gets an editor attached to the same Ubuntu distribution that the session's Claude Code process, tools, and git are using, so she can make her change there.